**Q: Joint UMAP after scANVI label transfer: which representation goes into the neighbor graph, and what should the plot be colored by?**

Use the scANVI latent representation. In the label transfer reference of the scvi-tools skill (bio-research plugin, Anthropic's knowledge-work-plugins repository), `adata_combined` is the concatenated reference and query data, with both models' embeddings stored in `obsm["X_scANVI"]`. Neighbors are computed on that embedding, the UMAP follows, and the plot is colored three ways in two columns. The `dataset` column shows reference versus query, `cell_type` holds the reference annotations, and `predicted_cell_type` holds the labels transferred to the query.

```python
sc.pp.neighbors(adata_combined, use_rep="X_scANVI")
sc.tl.umap(adata_combined)

sc.pl.umap(
    adata_combined,
    color=["dataset", "cell_type", "predicted_cell_type"],
    ncols=2
)
```